Last month a colleague happened to notice that a stunning score for the team's Claude-based recycling-sorting helper was wrong. Nobody had planned to look; she was opening the results for another reason. The developer wants something sturdier than luck.

The `/claude-api hillclimb` workflow, used to improve a Claude-powered app against a fixed eval, sets a default attitude: a too-good-to-be-true number is a measurement bug until a manual cross-check says otherwise. It also makes the cross-check a routine step of the process instead of a fortunate catch.

In practice, the team adds a standing item to its procedure. They recompute the headline figure by hand from the per-instance values in `results.jsonl`, ignoring any aggregate field in a manifest. Aggregation errors such as mean versus sum resemble real breakthroughs, so a surprising jump counts as a result only after that check agrees.